**Async tool calls in responses that call several tools (Claude API)**

An async tool call is a call that your application answers at once with a running result (a `tool_result` with `"status": "running"`), sending the real output later. Async calls also work with parallel tool use, where one Claude response calls several tools, and some of those calls can be async. Only calls to custom tools defined in the request qualify. Calls to server tools, MCP connector tools, Anthropic-schema client tools such as bash, or the wait tool can't be async. The model must support async tools, and `tools` must include the wait tool:

```json
{ "type": "wait_20261101", "name": "wait", "max_wait_seconds": 600 }
```